On the event stream of Claude Managed Agents (beta), the type `session.error` marks an event that reports an error from the session. With the Python SDK, the message is at `event.error.message`. A defensive read checks `event.error` first and falls back to `"unknown"`. In this loop, `stream` is an open session event stream:

```python
for event in stream:
    match event.type:
        case "session.error":
            error_message = event.error.message if event.error else "unknown"
            print(f"\n[Error: {error_message}]")
            break
```